`dual_channel_result` is a helper function defined in the example Rust weather server for the Model Context Protocol (MCP), which uses the `rmcp` crate. It takes a text string and any serializable value. It converts the value to JSON, builds a successful `CallToolResult` from the text, and stores the JSON in `structured_content`. A serialization failure is mapped to an `ErrorData`.

```rust
fn dual_channel_result(
    text: String,
    structured: impl Serialize,
) -> Result<CallToolResult, ErrorData> {
    let value = serde_json::to_value(structured).map_err(|e| {
        ErrorData::internal_error(format!("failed to serialize structured content: {e}"), None)
    })?;
    let mut result = CallToolResult::success(vec![ContentBlock::text(text)]);
    result.structured_content = Some(value);
    Ok(result)
}
```